**`in_array` check returns false after PHP SDK upgrade, no exception**

Claude PHP SDK v1 (API version `2026-10-21`). This was true before the upgrade. Why false now?

```php
$tool = CodeExecutionTool20250825::with(allowedCallers: [AllowedCaller::DIRECT]);
in_array(AllowedCaller::DIRECT, $tool->allowedCallers, true);
```

**Answer:** In v1, an enum case that you pass to `with()` or a setter is stored as the case's value. You are comparing that stored value with the case itself, so the result is false, and nothing throws to alert you. Compare with the case's value:

```php
in_array(AllowedCaller::DIRECT->value, $tool->allowedCallers, true);
```

Because the failure is silent, search your code for other places that read back a property you set and compare it with an enum case.